**Is listing an internal MCP host under `mcp.private_hostnames` enough, or does self-hosted Claude Managed Agents want it somewhere else too?**

It needs both lists. The server connects only to MCP servers whose exact hostnames appear in `mcp.allowed_hostnames`. That setting has no default, and without it the server connects to no MCP server at all.

`mcp.private_hostnames` names which of the allowed hosts may resolve to a private address, so its entries are drawn from `mcp.allowed_hostnames`. For a host such as `tools.corp.example.com` that resolves privately, add the name to the allowed list and then to the private list. The private list is file only and has no environment variable. Put it in the YAML settings file, which is `compose.config.yaml` on Docker Compose or the `server.config` Helm value on Kubernetes, and restart your servers afterward.